Five operations (create, get, list, update and delete) are available to Claude for tags, and the same five exist for post templates. The tag tools are `create_tag`, `get_tag`, `list_tags`, `update_tag` and `delete_tag`. Their template counterparts are:

```
create_post_template
get_post_template
list_post_templates
update_post_template
delete_post_template
```

Reusable templates and tags serve to organize social media content, and the tools that handle them come from the Buffer plugin listed in the Claude Marketplace.